# Decision Guide: When a Recalculated Figure Does Not Match

In Anthropic's anthropics/financial-services repository, the Pitch Agent plugin's pitch-deck skill has Claude recompute pre-calculated figures from source data. Its calculation reference lists three red flags, each with likely causes.

**If a valuation multiple differs**, first confirm the direction of the division, which is Enterprise Value (EV) over the metric and not the reverse. EBITDA below means earnings before interest, taxes, depreciation and amortization.

```
EV/Revenue Multiple = Enterprise Value ÷ Revenue
Implied EV = Revenue × Multiple

EV/EBITDA Multiple = Enterprise Value ÷ EBITDA
Implied EV = EBITDA × Multiple
```

A passing case looks like this: a $436m deal on $45m of revenue gives 9.69, which agrees with a claimed 9.7x. When the arithmetic is right and the gap remains, suspect a different metric definition, such as LTM (last twelve months) vs. NTM (next twelve months), or Revenue vs. Net Revenue.

**If a projection differs by more than 5%**, look for a different base year, a different compound annual growth rate (CAGR), or rounding.

**If a consensus differs**, meaning a figure combined from several estimates, the likely explanation is that certain data points were left out or outliers were treated another way. For a consensus projection, retrace the reference's method, which applies the consensus CAGR to the midpoint of the size range. In its example a $15-22bn range has an $18.5bn midpoint. Six years at 16% produce $45.1bn and six years at 17% produce $47.5bn, for a consensus of $45-48bn.

**If doubt remains**, the reference directs Claude to record the discrepancy in a footnote and to show the calculation methodology.